**`prefix_diff.py --scan`**

`prefix_diff.py --scan` is the code-scanning mode of the script used in the `/claude-api preserved-thinking-migration` workflow. It searches an application's repository for code that may edit content already sent to the Claude API, and prints `file:line` leads grouped by cause.

```text
python3 shared/preserved-thinking-migration/prefix_diff.py --scan path/to/repo
```

Such edits matter on models with preserved thinking: Claude Fable 5.2, Claude Mythos 5.2, Claude Fable 5.1, Claude Mythos 5.1, Opus 5.5+, Sonnet 5.5+ and Claude Haiku 5.5. On these models each `thinking` block's `signature` records the conversation that produced it, so editing an earlier turn invalidates the thinking blocks after the edit.